**What's the exact sequence to recover from `Remote Control got an unexpected server response` in Claude Code and get back to my conversation?**

There are four steps. Exit Claude Code first. From your shell, update it and then resume the conversation:

```bash
claude update
claude --continue
```

Once the conversation is back, reconnect Remote Control, the link between your local session and claude.ai/code or the Claude mobile app, by entering this in the session:

```text
/remote-control
```

The update matters because the message means the Remote Control server replied in a form your installed version of Claude Code couldn't read, either while creating the remote session or while fetching its credentials.